**Haiku sub-agent recipe, Apple financials: what format are the sales numbers in?**

Markdown tables. In the sample output of the Claude Cookbook recipe "Using Haiku as a sub-agent", Claude Haiku 5.5 set the current quarter beside the same quarter of the prior year and included dollar-change and percent-change columns. One table from the Q2 FY2023 extraction reads:

```markdown
| Metric | Q2 FY2023 (Apr 1, 2023) | Q2 FY2022 (Mar 26, 2022) | $ Change | % Change |
|---|---|---|---|---|
| **Total Net Sales** | $94,836 million | $97,278 million | $(2,442) million | (2.5%) |
```

Year-to-date figures came in separate tables. Those covered nine months in the Q3 FY2023 report and six months in the Q2 FY2023 report.